After running `/effort high` in a terminal on her laptop, a data engineer opened her settings file expecting to see `effortLevel` change. It had not, and she assumed the command had failed to save.

The choice was saved in a different key. In an interactive Claude Code session on your own machine, `/effort low`, `medium`, `high`, or `xhigh` stores the level for the active model under `modelSettings` and does not write `effortLevel`. Her memory comes from older releases: before v2.1.251, `/effort` did write `effortLevel`.

The two keys have different jobs. `effortLevel` is the default for models with no saved level, and within the same settings file Claude Code uses a model's saved level instead of it. Some interactive picks last for one session only, so she should read the message `/effort` prints, which says which happened.